A procurement manager at a retailer sees the same kinds of agreements cross her desk every week, and each one waits hours for markup. She asks how a legal team might speed up documents that recur this often.

Anthropic's legal team writes skills for Claude to streamline review of specific document types, like NDAs (non-disclosure agreements) and third-party vendor agreements. These skills belong to its contract redlining workflow, in which Claude compares document versions in Google Docs and Microsoft 365, highlights the changes, and recommends language from the company's commercial playbook.

Anthropic reports that this workflow has reduced redlining from hours to minutes per agreement. That figure describes Anthropic's own team, where a lawyer still reviews the work before anything moves downstream.